The video container in the Zoom Meeting SDK for Windows, `ICustomizedVideoContainer`, has no method for resyncing its surface after a window move. According to the Zoom plugin's Custom UI architecture page, that is likely because it deals with moves internally or uses the FLIP model, which avoids the issue; the page presents this as probable, not confirmed. Only the share interface, `ICustomizedShareRender`, declares such a method: `virtual SDKError HandleWindowsMoveMsg() = 0;`.